**Keeping a typed task when leaving INSERT mode in agent view**

Vim users who typed a task into the input of Claude Code's agent view and pressed `Esc` used to lose the text, because the key emptied the input. Release v2.1.239 made the key match the main prompt: the draft stayed in place and the mode moved from INSERT to NORMAL. The change applied when vim editor mode was turned on. Agent view, which `claude agents` opens to dispatch and watch background sessions, is in research preview, so its shortcuts may change.